**Which category covers an AWS timeout in Claude Code**

A timeout while Claude Code waits on AWS can look like a connectivity fault, but it is categorized as authentication rather than network. That holds for a 60-second wait (`Timed out after 60s waiting for AWS`), for default-chain credentials that did not resolve in time (`AWS default-chain credential resolve timed out`), and for a timed-out request (`A request to AWS timed out. Check your network and proxy settings, then try again.`).